Reorder alerts can go out as soon as stock falls to or below the reorder point, with no wait for a nightly batch. One illustrative implementation makes the check and handles failures by logging and re-raising:

```python
      if response['Attributes']['qty_on_hand'] <= response['Attributes']['reorder_point']:
          send_reorder_alert(response['Attributes'])

  except Exception as e:
    logger.error(f"Error processing inventory: {str(e)}")
    raise
```

Here `response` comes from a DynamoDB `update_item` call using `SET qty_on_hand = qty_on_hand + :qty_change`, run for every entry in `event['Records']` after its body is parsed as JSON. The code belongs to the Python3 AWS Lambda `lambda_handler` in Anthropic's Code Modernization Playbook.